You look through a Claude Managed Agents session's events for the code that the agent wrote to call a tool, and you find only the familiar event types for the call itself. Nothing is missing. When a call runs, it emits the types of events that any other session would, while the script that made the call and the output it gave the agent are never shown. That is the expected behavior of the beta async tools feature.